Batch mode in Zoom Scribe is the choice that the `scribe` skill of the partner-built Zoom plugin for Claude recommends when call archives or media libraries already live in S3. The developer builds a batch request with an input prefix and an output prefix and submits it:

```
POST /aiservices/scribe/jobs
```

Job state is tracked by webhook or by polling. Reading `/jobs/{jobId}/files` shows success or failure for each file, and the outputs are then ingested into search, analytics or storage.